To make every Claude Code telemetry event show a developer's email address and directory ID, an administrator writes both values into that user's managed settings file. This is useful when Claude Code authenticates with a direct API key or against Amazon Bedrock, Google Cloud's Agent Platform, or Microsoft Foundry, since the built-in `user.id` then names just the installation. The email goes in `enduser.id`, the directory ID in `enduser.directory_id`, and both belong to the `OTEL_RESOURCE_ATTRIBUTES` environment variable:

```json
{"env": {"OTEL_RESOURCE_ATTRIBUTES": "enduser.id=jdoe@example.com,enduser.directory_id=S-1-5-21-..."}}
```